To save usage while a user was away, Claude Code began on December 16, 2026 to watch for runs of turns triggered by background tasks. Eight such turns in a row marked the threshold, and the behavior applied in VS Code, the desktop app and cloud sessions. Past that point, version 2.1.349 showed prompt suggestions less often.